Anthropic's OpenTelemetry export, which is in beta, sends traces to any platform that accepts OTLP, the OpenTelemetry Protocol. The traces it sends cover Messages API requests and Claude Managed Agents sessions. Acceptance of OTLP is the condition Anthropic states for the receiving platform, so the feature is not tied to one named observability product.